Team and Enterprise admins who need to govern Claude's browser access can switch the extension on or off for the whole organization and set up allowlists and blocklists of sites. Anthropic described these controls on December 18, 2025, as Pro, Team and Enterprise plans gained access and the product reached every paid plan. That product is Claude in Chrome, which an update without a date on Anthropic's post now lists as generally available.